An appliance repair company lets customers show a broken dishwasher to a technician over video in its iOS app. Farid, the company's mobile developer, is asked to let a customer get back into a video session by opening a link.

For the Zoom Contact Center iOS SDK this is the rejoin flow. The contact-center iOS lifecycle reference in the Zoom plugin, a partner-built Claude plugin in Anthropic's knowledge-work-plugins repository, gives it four steps:

1. Configure the app URL scheme and the admin rejoin URL.
2. Forward the `open url` callback to a rejoin handler.
3. Call the video service rejoin API with a prepared `ZoomCCItem`, the object that holds the channel type and its `entryId` or `apiKey`.
4. Push the returned view controller in the completion block.

Farid's work thus begins with configuration of both the scheme and the URL, and ends inside the completion block.